**We run a lot of webinars on Zoom and want an integration that sets them up and edits them. Which permissions are there for webinars?**

The one that matches your description is `webinar:write`, which covers creating and updating webinars. The Zoom plugin, a partner-built Claude plugin in the anthropics/knowledge-work-plugins repository, lists it in its OAuth scopes reference as one of three webinar scopes (permissions requested during OAuth authorization).

The other two are `webinar:read`, for viewing webinar details, and `webinar:master`, for full webinar access. These unsuffixed scopes reach only the authenticated user's data. If the integration has to act for all users in the account, the corresponding admin scopes are `webinar:read:admin`, `webinar:write:admin` and `webinar:master:admin`.